**Checking that Claude can add milk to an on-screen list**

Priya built a shopping list that renders inside Claude as an MCP App, an interactive UI served by her MCP server. She wants proof that Claude can change the list when asked. The feature involved is an app tool, which her view (one rendered instance of the UI) registers as `add_item`. She tests it in Claude on the web:

1. Add the server as a custom connector.
2. Start a new conversation with the unified Claude experience, which combines chat and Cowork.
3. Set the message box's permission setting to **Manual**.
4. Ask Claude to open the app, naming the connector.
5. In a second message, ask Claude to add milk.

Claude asks her to approve the **Add item** tool, and milk appears in the view once she allows it. App tools aren't available in every organization or conversation.